**Task budgets: a soft hint that the API does not enforce**

Task budgets, a beta feature of the Claude Messages API (`task-budgets-2026-03-13` header), tell Claude how many tokens a whole agentic loop may use. They work as guidance, and the API does not stop Claude at the number. A supported model such as Claude Opus 5.6 might occasionally go over when it is midway through an action whose interruption would be more disruptive than its completion. Enforcement of output length stays with `max_tokens`: a response that reaches it is truncated and ends with this stop reason.

```json
{"stop_reason": "max_tokens"}
```